# Exercise: which files would a directory walk pick up?

Suppose `ant apply`, the resource sync command in Anthropic's `ant` CLI (2.18.0 or later), is pointed at the root of this Claude Managed Agents project. Unless noted, no file has a top-level `type:` key. Decide which entries are treated as resources.

```
1  agents/triage/agent.md
2  agents/triage/environment.yaml
3  agents/triage/vault.yaml            # contains type: vault
4  agents/triage/deployment-hourly.yaml
5  config/vault.yaml
6  config/prod-environment.yaml
7  config/environment_prod.yaml
8  memory_stores/tickets.yaml
9  tools/labeler/SKILL.md
```

## Answers

**1 to 4: all recognized.** They form the one-directory-per-agent layout, in which `agent.md` has its environment, vault and `deployment-<name>.yaml` files beside it. Entries 1, 2 and 4 match because the filename is, or starts with, a resource kind. A file named for its kind alone takes the directory's name, `triage` in this case. Entry 3 matches through its `type: vault` line.

**5: not a vault.** The kinds that a filename can signal are `agent`, `environment`, `memory_store` and `deployment`. A name never makes a vault, so this file needs `type: vault` or a place in `vaults/`.

**6: not recognized.** The kind has to come first in the name.

**7: recognized.** `environment` leads the filename.

**8: recognized.** A file directly in `agents/`, `environments/`, `memory_stores/`, `vaults/` or `deployments/` counts whatever it is called.

**9: recognized.** Any directory that holds a `SKILL.md` is applied as a skill, so the resource is `tools/labeler`.

Adding a top-level `type:` key to entry 6 would change its answer, because that key alone makes a file look like a resource.